**How do I test a telemetry destination on Google Cloud (Anthropic managed)?**

Send an empty POST to `claude.googleapis.com` and authenticate with an access token from gcloud. The beta Test a Telemetry Destination path sits behind a prefix that names your Google Cloud project:

```bash
curl https://claude.googleapis.com/v1/projects/$ANTHROPIC_GOOGLE_CLOUD_PROJECT/locations/global/claudeOrganization/invoke/v1/organizations/telemetry_destinations/$DESTINATION_ID/test \
    -X POST \
    -H 'Content-Length: 0' \
    -H 'anthropic-version: 2026-10-21' \
    -H "Authorization: Bearer $(gcloud auth application-default print-access-token)"
```

Fill in `ANTHROPIC_GOOGLE_CLOUD_PROJECT` and `DESTINATION_ID`. The command `gcloud auth application-default print-access-token` produces the bearer token each time you run the request, and the location in the path is `global`.